**One list for auditing retired MCP features**

Sean is reviewing a Model Context Protocol (MCP) server inherited from a contractor. To learn which parts rely on retiring features, he has been opening old changelogs one by one and copying findings into a notebook.

The MCP Deprecated registry saves that work. Kept at `docs/specification/draft/deprecated.mdx`, it is the single list of every MCP specification feature in a Deprecated or Removed state. A deprecated feature is listed with four details: its deprecation Specification Enhancement Proposal (SEP), the revision in which it became Deprecated, its migration path, and its earliest removal.

Sean can compare the features that the server uses against the registry. For each deprecated match, the migration path says what to change, and the earliest removal gives the first revision in which the feature could be gone, which lets him order the fixes.